**Banning one plugin catalog**

Amara administers Claude Code for an advertising agency. Developers may use most plugin catalogs, but one repository keeps shipping broken plugins and she wants it out. The managed setting `blockedMarketplaces` fits: it is a blocklist of marketplace sources, meaning the git repositories, URLs, or local paths that Claude Code fetches catalogs from.

Claude Code checks this blocklist before the `strictKnownMarketplaces` allowlist, so it also helps in organizations that run both. The match is on the source. If a developer already registered a marketplace from a source that Amara's entries don't match, such as a copy of the catalog at another address, `blockedMarketplaces` leaves that marketplace alone.